A half-dozen full classes created in under two minutes is a result that ClassDojo has seen from teachers, according to Anthropic's case study, which also says class roster setup now takes seconds where it used to take 20-30 minutes. Teachers photograph a roster or a whole school directory, and Claude-powered AI interprets the differing data structures, matching and updating existing records so that manual entry of student information is skipped. The feature is ClassDojo's photo-based roster import.